**GitLab merge request labels in agent view (Claude Code v2.1.233)**

Agent view, Claude Code's research-preview screen for background sessions (`claude agents`), gained better GitLab handling in v2.1.233. For a session linked to a GitLab merge request, the row's label switched to GitLab's own reference syntax, such as `!1234`, in place of `#1234`. The release also let users paste the merge request's URL into the dispatch input, the field for describing new tasks, to select that session. Previously, a pasted merge request URL matched a session only when its first prompt contained the URL.